**Shipping new files for an organization-owned Plugin**

Releasing an update to a Plugin that the organization owns means uploading the new files to `POST /v1/organizations/plugins/{plugin_id}/versions` in the Claude API. Members then receive that upload as the served version, unless the served version was pinned earlier (Update Plugin, `POST /v1/organizations/plugins/{plugin_id}`, pins it), in which case what members get does not change. The upload call is named Create Plugin Version.